**Budgeting time for a RAG evaluation**

About 5 to 6.5 seconds per question was the pace when generated answers were graded end to end, compared with roughly one second per question when only retrieval was measured, where 100 questions finished in 1:29. Both figures come from the recorded Level 3 run, using Claude 3 Haiku to generate and Claude 3.5 Sonnet to judge, in Anthropic's July 2, 2024 Claude Cookbook guide on retrieval augmented generation (RAG). Full runs may hit rate limits depending on usage tier, and the end-to-end evaluation can be skipped to conserve tokens.